Checking a box on a PDF form with no fillable fields means placing the text "X" over the checkbox square. FORMS.md, in the PDF skill of the research-agent demo in anthropics/claude-agent-sdk-demos, states the rule in capitals: "TARGET THE SQUARE for the entry bounding box, NOT THE TEXT". The word beside the square, for example "Yes", gets a separate rectangle. In `fields.json` the square is the `entry_bounding_box`, the word's rectangle is the `label_bounding_box`, and the "X" is the `text` inside `entry_text`.

```
"entry_bounding_box": [140, 525, 155, 540],
"label_bounding_box": [100, 525, 132, 540],
"entry_text": {
  "text": "X",
}
```